**HTTP 529 and its streaming counterpart**

HTTP status code 529 is what a non-streaming Claude API request normally corresponds to when usage is high and the API is overloaded. With streaming, the condition shows up as an error event within the stream, and that event is named `overloaded_error`. The pairing of the status code with the event was recorded in a reference answer used to evaluate the RAG system in Anthropic's July 2, 2024 Claude Cookbook guide "Retrieval augmented generation".